Claude Corps host organizations sign agreements with two parties, CodePath and Social Finance. The webinar "Claude Corps Cohort 2: How to Become a Host Organization" treats the subject under the topic "Contracts and grants", going over what a host signs and at what point. Both organizations are represented among its featured speakers: Chris Coleman is Chief Product Officer at CodePath, and Jake Edwards is Managing Director, Impact Investments, at Social Finance.